**Q: A little dot just appeared on the Settings menu in our Claude for Government tenant admin portal. I assumed it was an announcement I could ignore. Is it?**

Don't ignore it. That notification dot signals that a required readiness step is unfinished. As a tenant administrator, go to **Settings > Readiness** in the tenant admin portal to see which one. The Readiness page shows what is blocking your organizations from using Claude and where to resolve each item. The usual pattern is to work through the page a single time while you first set up the deployment, and afterward to come back any time the dot shows on the **Settings** menu.